**I built an artifact in my own Claude Code session and dropped the link in Slack. I figured mentioning @claude in a page comment would get Claude Tag to edit it. Why is nothing happening?**

Page comments reach Claude Tag only on pages it published from a Slack channel or from a thread in a channel. An artifact that you published from your own Claude Code session and then linked in Slack is not one of those, so the comment route doesn't apply.

A page that Claude published in a Slack direct message is excluded in the same way. In both cases, ask for changes in the conversation where the page was made: the Claude Code session for your artifact, or the direct message for a page created there.